An insurance claims agent gathers photos, policy details and repair estimates through several tools, and adjusters watch its running notes in a sidebar. It runs on Claude Sonnet 5.5 with `"between_tools"`, so there is no reasoning before responses. The lead developer is drafting a checklist for moving to Claude Sonnet 5.6.

Two items belong on that list. First, Claude Sonnet 5.6 always thinks, which can add cost and latency; starting at `low` effort through `output_config.effort` limits both. The `"between_tools"` value has to come out of the request, because Claude Sonnet 5.6 rejects it. Second, the sidebar depends on progress updates, the notes written between tool calls that arrive as `thinking` blocks. On Claude Sonnet 5.6, updates longer than a sentence or two are hidden by default and come back as empty `thinking` blocks unless the display value is set to show them.